**AEM plugin for Claude: which tools, and how many?**

Five. The Claude marketplace listing for the Adobe Experience Manager (AEM) plugin names them under the heading "Tools":

- `list-aem-environments`
- `lookup-api-spec`
- `read-api`
- `write-api`
- `delete-api`

Three of the names end in `-api` and begin with an operation: read, write or delete. The other two names refer to AEM environments and to an API spec. The listing shows these tools by name only, next to its description of the plugin as a way to create, edit, search and publish pages and content fragments, search for assets and generate renditions of assets in AEM.